For months, a freelance data engineer named Aiyana has emailed zipped folders of her Claude Code skills and hooks to colleagues. Recipients can't tell which copy is newest, and she has no organized way to offer her work to other people.

What she needs is to publish a Claude Code plugin. A plugin is a directory of skills, agents, hooks, and MCP servers with a `plugin.json` manifest that names it, and publishing versioned releases is one of the reasons to make one.

Publishing has three parts: Aiyana versions the plugin, puts it in a marketplace, and submits it for review. Her manifest, stored at `.claude-plugin/plugin.json`, can carry a version field:

```json
{
  "name": "my-plugin",
  "description": "Migrated from standalone configuration",
  "version": "1.0.0"
}
```

Before publishing, she can load the folder for one session with `claude --plugin-dir ./my-plugin` to confirm that each component works.